**As an admin, I figured I could upload a plugin into any marketplace, including a teammate's personal one. What will the API refuse?**

Several targets are refused by `POST /v1/organizations/plugins` in the Plugins API (Claude Enterprise organizations only). A member's personal marketplace as `marketplace_id` returns `403`. An ID that is not a marketplace of your organization returns `404`; take the right one from `GET /v1/organizations/plugin_marketplaces`. A marketplace that is synchronized from Git, or that already holds 1,000 plugins, returns `400`. In that case, upload to another `manual` marketplace or change the repository instead.

The payload can be refused as well. An upload that breaks the upload requirements gets a `400`, and a request body over 200 MB gets a `413`.